**Finding the person a spending cap belongs to**

An engineering manager named Tomás sees a row in his team's spending report and needs to tie the cap to one specific colleague. The report comes from the `anthropic_effective_spend_limits` data source in the Anthropic Terraform provider, which is in public beta and may have breaking changes.

Each entry in the data source's `items` list has nested `scope` and `source` attributes, and each of those has a `user` variant. That variant holds one read-only String attribute, `user_id`, which is the tagged ID of the member the spend limit applies to. The paths Tomás needs are:

```
items.scope.user.user_id
items.source.user.user_id
```

The `user` variant has no other attribute. For a display name or email address, Tomás reads `name` or `email_address` under `items.actor.user_actor`, and both are null when the account is unavailable or has been deleted.